**What stops the legal-clinic plugin's semester handoff from moving or closing a client's case without oversight?**

The `/semester-handoff` skill in Anthropic's claude-for-legal repository classes both closing a case and transitioning it to a new student as consequential actions, and it puts a gate in front of them. That gate is the supervision workflow recorded under the `## Supervision style` heading of the clinic's configuration file:

```
~/.claude/plugins/config/claude-for-legal/legal-clinic/CLAUDE.md
```

A second safeguard reinforces it: the Part 0 role check, which confirms that a licensed supervising attorney owns the setup. The supervision style can be a formal review queue, configurable flags or lighter-touch.